Sam volunteers with a neighborhood merchants' association. Members are skeptical of AI training made by people who have never run a shop, and before recommending a course Sam wants to know who built it and how it is licensed.

The Claude Academy course "AI Fluency for small businesses" was created in partnership between four organizations: Anthropic, the maker of Claude; PayPal; Prospect Butcher Company; and MAKS TIPM Rebuilders. The last two are the small businesses featured throughout the course. Prospect Butcher Company is a Brooklyn butcher shop, MAKS TIPM Rebuilders is an automotive power-module rebuilder, and each uses AI to grow. The course is copyright 2026 Anthropic and is released under the CC BY-NC-SA 4.0 license, so Sam should consult that license's terms before reusing any of the material.